**Six shell variables that shape a Docker Compose restore of self-hosted Claude Managed Agents**

What your terminal exports can change how a database restore behaves. Four variables must be cleared, and two must be set when they apply to your stack. Run every `docker compose` command of the restore from the terminal that you prepared.

| Variable | Action | Reason or condition |
|---|---|---|
| `ANTHROPIC_BASE_URL` | Unset | Compose would pass it to your server, which uses it for model calls. |
| `ANTHROPIC_API_KEY` | Unset | The same applies. |
| `ANTHROPIC_AUTH_TOKEN` | Unset | The same applies. |
| `CMA_SANDBOX_WORKSPACE_KEEP` | Unset | A value in the terminal can re-enable idle cleanup, which must be off for a restore. |
| `COMPOSE_FILE` | Export | It's needed when the stack uses extra Compose files. |
| `COMPOSE_PROJECT_NAME` | Export | It's needed when the stack has a custom project name. |

`COMPOSE_FILE` must name all the files, not just the extras. Include `docker-compose.yml` and any `docker-compose.override.yml`. A stack with an egress file would use:

```bash
export COMPOSE_FILE=docker-compose.yml:docker-compose.egress.yml
```

The clearing commands are:

```bash
unset ANTHROPIC_BASE_URL ANTHROPIC_API_KEY ANTHROPIC_AUTH_TOKEN
unset CMA_SANDBOX_WORKSPACE_KEEP
```

With the terminal ready, reduce the stack to just its database in three moves:

1. Stop the stack with `docker compose down`, run from the Compose directory where you most recently started it. If a redeploy failed, that directory is the old release's.
2. Change to the old release's Compose directory and remain there until the restore is finished.
3. Bring up the database with `docker compose up -d --wait postgres`.